**`TypeError` from `handle_zoom` and malformed tool calls**

`handle_zoom` is the Python function in the Claude Cookbook's zoom tool notebook that crops a region from the full-resolution original image and returns it magnified. The manual tool loop wraps it in a `try` that catches `TypeError`. A malformed call from Claude triggers that exception, for example one missing a coordinate, which is possible when a turn is cut off mid-call. The error goes back as a text tool result, so the model can correct itself and the loop keeps running.

```python
try:
    result = handle_zoom(
        originals[image_index], views[image_index].size, **inputs
    )
except TypeError as e:
    result = [{"type": "text", "text": f"Error: invalid zoom arguments ({e})"}]
```